**Which everyday Claude Enterprise features are Eligible Services?**

An organization whose Primary Owner activated HIPAA compliance and accepted a version of Anthropic's Business Associate Agreement (BAA) after 12/2/25 has several Claude Enterprise features covered as Eligible Services. The acceptance date matters, because the coverage is tied to BAA versions accepted after it. Four of the features with this covered status are Research, Web Search, Voice, and Chat.